A tooling designer inherits a bracket file from someone who left the company. She edits the value that seems to set the distance between the holes, and the holes stay where they are.

The design-space-explore skill in Anthropic's Claude for Manufacturing plugin describes this problem: not every dimension that looks like a parameter is driving anything, meaning that other geometry regenerates when it changes. A hole pattern might be positioned by a sketch constraint that ignores the "hole_spacing" parameter the engineer thinks controls it. A fillet radius might be hard-coded on one feature and parametric on another of the same name.

Such a CAD model looks parametric in the tree and is not. The failure doesn't show up until variant generation is already running, so the skill runs its parametric check first and tests each named parameter before generating.